Before asking for new network access, an agent doing a build engineer's release work inside an OpenShell sandbox needs to see which rules are already in force. OpenShell provides a sandbox-local policy API for this, reachable from the sandbox at `http://policy.local`. NVIDIA's OpenShell Policy Advisor guide (v0.1.2, copied into anthropics/claude-quickstarts) lists the endpoint that reports the rules:

```
GET http://policy.local/v1/policy/current
```

The response is the current effective policy, returned as YAML. In the guide's workflow for a `policy_denied` error, this call is the second step: the agent first reads the denial response body, then fetches the current policy, and drafts a proposal for a new rule only later. The same API at `http://policy.local` also serves recent denials and accepts proposals.